**Q: Am I right that in Claude Code I can ask for a sub-agent to run at a particular effort level?**

Yes. Claude Code 2.1.292 added an `effort` parameter to the Agent tool, the tool through which Claude runs sub-agents. With it, Claude runs a sub-agent at the effort level you ask for.

That release also set a length limit on agent names, which may have at most 256 characters. The handling depends on where the name appears. An agent name longer than 256 characters is rejected, while a `name` longer than that in a skill or in a plugin file is ignored.